Sam answers the phone at a kitchenware business. A customer calls about a refund the owner declined last week, and Sam needs to know what was decided.

In the refund-denial example of the ticket-deflector skill in Anthropic's Small Business plugin, that record is a note on the customer's HubSpot contact. It is labelled "Ticket Deflector" with the date, and it records the transaction and amount, the decline and its reason, the alternative offered, what is awaited from the customer, and any commitment the owner made. The sample note begins "Ticket Deflector — 2026-07-27: Refund requested on PP-5512-XXXX (USD 329, 14 months old). Declined — outside 60-day window." It then lists the warranty claim, the awaited video and the owner's repair-cost promise.

The owner also gets a one-line report: reply sent, refund declined and why, alternative offered, and note logged.